Code that sends Messages API requests and wants Claude's tool calls executed automatically has that option across a wide set of platforms. It can reach Claude directly through the Claude API, through AWS (Claude Platform on AWS, Amazon Bedrock or Amazon Bedrock (bedrock-runtime)), through Claude Models on Google Cloud in its Anthropic managed or Google managed form, or through Microsoft Foundry. In every case the automation is available for all models and carries beta status. The SDK feature that provides it is the tool runner.